Claude's web fetch tool hands back what it retrieves inside the API response. In a streamed Messages API response, for instance, an article arrives in a `web_fetch_tool_result` block, which holds a `web_fetch_result` with the URL and the document content. That return path is one part of the tool's data handling. A separate part sits with the fetched site, whose publisher might retain data about the request in line with its own policies.